**Would a smaller thinking budget get past the 400 on Claude Sonnet 5?**

*Claude Sonnet 5 rejects my Messages API request whenever `budget_tokens` is in it. I tried 8000, then 2000. What's the allowed value?*

No value is allowed. `budget_tokens`, the fixed token allowance for extended thinking, has been removed on Claude Sonnet 5 and later, Claude Opus 4.7 and later, and Claude Fable / Mythos 5, 5.1 and 5.2. Sending the parameter to any of those models returns a 400, whatever number it holds. Delete it and request adaptive thinking, which takes no budget:

```json
"thinking": {"type": "adaptive"}
```

Check every code path that builds the `thinking` object, since one leftover `budget_tokens` fails the request on these models.